# Worked Example: Compacting a Support Ticket Queue

Consider a customer service agent built in Python with the Anthropic SDK (0.74.1 or later) on a model older than Opus 4.6. For each ticket it classifies the issue, searches the knowledge base, sets a priority, routes to a team, drafts a response and marks the ticket complete. The history grows by thousands of tokens as the queue advances. The team is considering `compaction_control`, the parameter that makes the SDK replace the history with a summary when a token threshold is exceeded. With Opus 4.6, server-side compaction would be recommended instead.

**Locating the boundaries.** The first job is to identify natural compaction points, such as the end of an item or of a phase. In this queue they appear after several tickets have been completed.

**Checking the fit.** The Claude Cookbook tutorial of November 24, 2025 calls ticket processing a perfect use case. Tickets are largely independent of one another, the agent needs completion summaries rather than full tool results, compaction points occur naturally, and the loop is iterative and sequential. The same reasoning covers sequential processing in general and batch operations over hundreds of independent items.

**Listing what changes.** After compaction, the summary retains ticket IDs, categories, priorities, teams, outcomes and progress status. It loses the full text of knowledge base articles, the complete drafted responses and the detailed classification reasoning. That trade is usually acceptable, because completion records are enough to continue.

**Noting the exception.** A version of the task that requires a full audit trail needs access to every previous detail. Compaction should be avoided there, since a summary cannot supply everything.